**Rehearsing a Managed Agents deployment in commerce-agents**

A developer who wants to try a Managed Agents deployment of the shopping agent without deploying anything needs no special flag in Anthropic's commerce-agents repository. Passing the agent directory alone produces a dry run, and an actual deployment happens only once the `--live` flag is included. Both behaviors come from the script `scripts/deploy_managed_agent.sh`.

```bash
# Without --live this is a dry run.
scripts/deploy_managed_agent.sh shopping-agent/managed-agents/shopping-agent
```